To learn when meetings change status, a sales operations analyst wrote a timer that asks Zoom for a user's meetings once a minute, all day, whether or not anything happened.

The partner-built Zoom plugin's rate-limiting guide advises against this pattern, called polling, because each check is another API call. It recommends webhooks, where Zoom sends events to an endpoint in the app:

```javascript
// DON'T: Poll for meeting status changes
setInterval(async () => {
  const meetings = await zoom.request('GET', `/users/${userId}/meetings`);
}, 60000);

// DO: Receive webhook events
app.post('/webhook', (req, res) => {
  handleEvent(req.body);
  res.status(200).send();
});
```

The first block calls `GET /users/${userId}/meetings` every 60 seconds with `setInterval`. The second accepts a POST, passes the event body to `handleEvent` and responds with HTTP 200. For the webhook implementation itself, the guide points to zoom-webhooks.